Mei maintains a data pipeline and wants two workflows: one where Claude waits until someone asks for help in a comment, and one where Claude does a fixed job whenever a pull request opens. She is hunting for a switch that chooses between the two behaviors.

The Claude Code GitHub Action detects how to run from the workflow configuration, based on the `prompt` input. With no `prompt`, it runs in interactive mode and waits for the trigger phrase, `@claude` by default:

```yaml
- uses: anthropics/claude-code-action@v1
  with:
    anthropic_api_key: ${{ secrets.ANTHROPIC_API_KEY }}
```

With a `prompt`, it runs in automation mode and starts without a mention, subject to the checks on who can trigger runs:

```yaml
- uses: anthropics/claude-code-action@v1
  with:
    anthropic_api_key: ${{ secrets.ANTHROPIC_API_KEY }}
    prompt: "Check the changed files for outdated code comments"
```

Mei uses the first form for on-demand help and the second for the fixed job.